**Q: Notebooks and PDFs from the Read tool: do they come back as plain text in `content`?**

Neither of these shapes has a `content` key. In the Python Claude Agent SDK, a `Read` output of type `"notebook"` has a `file` object with `filePath` and `cells`, a list of the notebook's cells. An output of type `"pdf"` has a `file` object with `filePath`, `base64` (the PDF data, Base64-encoded) and `originalSize`, the file size in bytes.

```python
import base64

def handle(output: dict) -> None:
    f = output["file"]
    if output["type"] == "notebook":
        print(f["filePath"], len(f["cells"]))
    elif output["type"] == "pdf":
        pdf_bytes = base64.b64decode(f["base64"])
        print(f["filePath"], f["originalSize"], len(pdf_bytes))
```

A PDF can also arrive as type `"parts"`, the shape for pages extracted as images.